A Claude for Government member getting close to a 5-hour or 7-day usage limit began to be alerted ahead of reaching it, provided that the member ran Claude Desktop 19.56994.0 or a newer version. The alert covered three places: Chat, Cowork, and Code. These usage limit warnings were the addition made in release 2026.12.22.1.